# The Claude model catalog: latest, older and limited-access models

Claude models on Claude Platform are priced per MTok, meaning per million tokens, with separate base rates for input and output. Older models might still be available, but developers should default to the four latest models where possible.

| Latest model | Input / MTok | Output / MTok |
| :-- | :-- | :-- |
| Claude Fable 5.2 | $8 | $40 |
| Claude Opus 5.6 | $4 | $20 |
| Claude Sonnet 5.6 | $2 | $10 |
| Claude Haiku 5.5 | From $0.10 | From $0.50 |

Each of the four has a 1M-token context window and a maximum output of 128K tokens.

An older model is not necessarily a cheaper one. Claude Fable 5.1 and Claude Fable 5 share the 1M-token window and 128K output of Claude Fable 5.2, yet they cost $10 for input and $50 for output per MTok. Among the Opus models, Claude Opus 5.5 matches Claude Opus 5.6 at $4 / $20, while Claude Opus 5, Opus 4.8, Opus 4.7 and Opus 4.6 cost $5 / $25. All five of those older Opus models offer 1M tokens of context and 128K of output. Claude Opus 4.5 is also $5 / $25, with smaller limits of 200K context and 64K output.

The Mythos models have limited availability. Claude Mythos 5.2 costs $8 / $40, and Claude Mythos 5.1 and Claude Mythos 5 cost $10 / $50, each with 1M context and 128K output. Only organizations verified through one of Anthropic's verification programs, such as the Cyber Verification Program, can use them. An organization requests access by applying to the program that covers its use case.